# Design note: a per-model table for a request router

Our gateway sends each Claude API request to one of several models, and it needs to know what each model requires. We split that knowledge into values we record ourselves and values we look up.

## Recorded: the fast mode header

| Model | Fast mode status as of October 15, 2026 | `fast-mode-2026-02-01` header |
|---|---|---|
| Claude Opus 5.5 | Out of research preview, no access request | Not required, still accepted |
| Claude Opus 5 | Research preview | Keep sending |
| Claude Opus 4.8 | Research preview | Keep sending |

On that date Claude Opus 5.5 also received a default fast mode rate limit in the Start, Build, and Scale usage tiers, and its fast mode reached Claude in Microsoft Foundry for deployments hosted on Azure.

## Recorded: the high-volume route

Bulk traffic goes to Claude Haiku 5.5 (`claude-haiku-5-5`), launched October 7, 2026 as Anthropic's most capable model tuned for high-volume and latency-sensitive work. Its row lists a 1M token context window, 128k max output tokens, and adaptive thinking with the effort parameter.

## Looked up: the `between_tools` thinking type

Some callers ask for `thinking: {type: "between_tools"}`, which turns off up-front thinking. The router does not assume that a model accepts it. Since October 15, 2026, the Models API has reported support in `capabilities.thinking.types.between_tools`, on both endpoints:

```http
GET /v1/models
GET /v1/models/{model_id}
```

The router reads the list endpoint at startup and forwards the setting only to models that the field reports as accepting it.